**`invalid_grant` and `invalid_scope` for workload authorization grants**

`invalid_grant` and `invalid_scope` are standard OAuth errors, and they are examples of what an authorization server returns when a Claude Managed Agents workload authorization grant fails a check. The grant is a short-lived JWT that Anthropic sends to the token endpoint to identify an agent and its organization. Checks cover items such as issuer, signature, audience, time, scope and replay, and a token is issued only when all of them pass. The feature is in beta and available by request.